Spare parts for discontinued appliances are hard to find, and a repair shop's assistant often searches for model numbers that appear nowhere online. Each time, its alerting pages the on-call developer and its code retries the same request.

Those cases are not failures. With the web search tool on the Messages API, a search that runs successfully but matches nothing returns a `web_search_tool_result` whose `content` is an empty list:

```json
{
  "type": "web_search_tool_result",
  "tool_use_id": "srvtoolu_a93jad",
  "content": []
}
```

A real tool error looks different. Its `content` is a single object of type `web_search_tool_result_error` with an `error_code`, also inside a 200 response.

So the assistant, running on `claude-opus-5-6`, has three outcomes to separate: a list with results, an empty list meaning no matches, and an error object. Only the third belongs in the alerting rule.